**Q: Does the Batch API keep working with Anthropic's human review switched off?**

Yes, with one exception. You can use the Claude Platform Batch API in a workspace where Anthropic Human Review (Anthropic's review of automated safety monitoring findings) is off, unless your organization has a Legacy Zero Data Retention (ZDR) arrangement.

The exception follows the organization's arrangement, so it also covers workspaces that have since moved to Enterprise Frontier Safeguards, where Anthropic Human Review is always off.

If you're affected, you have two options:

1. Send the requests through the Messages API instead.
2. Send the batches from a workspace that has Anthropic Human Review on.